The "identify errors" step is where fine-tuning Claude for legal summarization starts. Fine-tuning, currently offered only through Amazon Bedrock, trains the model on a custom dataset, and this first step supplies the raw material. You collect cases in which Claude's summaries were inadequate. Typical examples are a missing critical legal detail, a misunderstanding of context, and inappropriate legal terminology. These problematic examples are then compiled into the dataset used for training.